**`user.tool_confirmation` and `user.custom_tool_result`**

`user.tool_confirmation` is the Claude Managed Agents event that allows or denies a pending tool call. It applies when a `session.status_idle` event has `stop_reason.type == "requires_action"`. The event names the call with `tool_use_id`, sets `result` to `"allow"` or `"deny"`, and has a `deny_message` field.

```
{"type":"user.tool_confirmation","tool_use_id":"<event id>","result":"allow"|"deny","deny_message":"..."}
```

`user.custom_tool_result` is a separate event that returns the output of a custom, client-executed tool, using `custom_tool_use_id` and `content`.